**The 4D Framework for AI Fluency: four competencies in two loops**

The AI Fluency Framework names four competencies for working with AI: Delegation, Description, Discernment and Diligence. It is also called the 4D Framework, or simply the 4Ds. Claude Academy's course AI Fluency for K-12 Educators applies the framework to the daily work of pk–12 educators, covering tasks that range from lesson planning to parent communication.

The four competencies form two pairs, and each pair is called a loop.

**The Delegation-Diligence loop** guides higher-level decisions about when to use AI. Its two members are these:

- *Delegation* is deciding what work should be done by humans and what work should be done by AI.
- *Diligence* is taking responsibility for how you use AI.

**The Description-Discernment loop** guides effective day-to-day interactions with AI. It also has two members:

- *Description* is how you communicate effectively with AI systems.
- *Discernment* is critically evaluating the work that AI produces.

A single task can touch all four. Consider a teacher preparing a class newsletter for parents. Choosing to let AI draft the calendar reminders while writing the personal opening herself is Delegation. Explaining to the AI what the newsletter should contain is Description. Reading the draft with a critical eye is Discernment. Accepting responsibility for how AI was used in the newsletter is Diligence. The first and last of these acts belong to the higher-level loop, and the middle two belong to the day-to-day loop.